Last week a finance analyst at a publishing house asked Claude several questions about royalty agreements held in Ivo. Now he is preparing a summary and wonders whether those questions and answers were kept anywhere on the Ivo side.

They were, because he was using the Ivo plugin from the Claude marketplace, which connects Claude to Ivo for contract questions, term comparisons and extracted data. With this plugin, each query and Ivo Assistant's reply are saved as a chat thread in the user's Ivo workspace. The thread is identified by `chatId`. The place for the analyst to look is therefore his Ivo workspace, where a thread holds both what was asked and what Ivo Assistant answered, and `chatId` is the identifier for that thread. The saving applies to each query, including any he makes later.